**Q: I'm about to try the payroll-prep skill in Anthropic's Small Business plugin. I assume that when it finds a bad timesheet entry it corrects it for me?**

No, it does not correct anything. The payroll-prep skill has a reference file, `anomaly_rules.md`, in the GitHub repository anthropics/knowledge-work-plugins. That file lists every payroll check, says when each one fires, and gives the words to use when reporting it. Every check ends the same way, by raising a flag to the business owner. A flag is a question about something that looks off, and the owner supplies the answer. The file states the limit in bold: "None of them fix anything."